**Q: We keep adding Plugins to our company's marketplace and I'd rather not configure who each one is for by hand. Does the Claude API have a marketplace-level default?**

It does. The Update Plugin Marketplace endpoint sets the default installation setting of one of the organization's own plugin marketplaces:

```
POST /v1/organizations/plugin_marketplaces/{marketplace_id}
```

An installation setting says which members a Plugin is for. Every Plugin in that marketplace without a setting of its own gets the default as its organization-wide setting. This includes Plugins added to the marketplace later, so it is not limited to the ones present when you make the call. The endpoint applies to the organization's own marketplaces.